**Scripted runs that never ask a question**

Kwame launches Claude Code from a script to scaffold projects. In his terminal, Claude offers multiple-choice questions and presents plans for approval, yet the scripted runs do neither.

Those interactions come from two tools. `AskUserQuestion` asks one to four multiple-choice questions, and `ExitPlanMode` presents a plan for approval. Both require user interaction, so in non-interactive mode with the `-p` flag, Claude Code offers them only when the run has a permission host, something that can receive the prompt.

Kwame can supply one in either of two ways. In an Agent SDK app, he passes a `canUseTool` callback. On the command line, he starts the `claude -p` run with `--permission-prompt-tool` and names an MCP tool that receives the prompt. With a host in place, the run offers both tools.